A bookkeeping app has an agent with a mix of tools. Some actions should simply run, some should wait until an accountant says yes, and for many the right answer depends on the particular call. The developer is sketching a three-way switch by hand.

That switch already exists in Claude Managed Agents (beta) as the permission policy, a setting that controls which tool calls can run. It has three types:

- `always_allow`: calls run without a check.
- `always_ask`: each call waits for your approval.
- `auto`: the server determines whether to allow the call, deny it, or ask you.

The accountant's sign-off maps to `always_ask`, the actions that simply run map to `always_allow`, and the case-by-case group maps to `auto`. A policy is written as an object in the agent's `tools` configuration, for example `"permission_policy": {"type": "always_ask"}`.